**What permissions does the admin console helper script need on Mac and Linux before Claude Code will run it?**

When Claude Code in the terminal is managed from the Enterprise Admin Console, it runs the **Helper script** or the **OTLP headers helper script** on macOS and Linux only if the developer's account can't change any of these:

- the script itself
- the interpreter on its `#!` line
- any file that an argument names
- every folder above those files

One way to meet the rule is to make them all owned by root with mode `755`. A root-owned script still fails if it sits inside a folder that the developer can change. The script also doesn't run when Claude Code itself runs as root.